**Which tools does Claude get from the Bronto connector?**

The Bronto connector in the Claude marketplace exposes 16 tools, the named operations Claude can call against your Bronto data:

```
create_monitor
create_saved_search
get_all_datasets_keys
get_coverage
get_datasets
get_datasets_by_name
get_error_summary
get_key_values
get_keys
get_saved_searches
get_usage
run_saved_search
search_logs
search_monitors
timeseries
validate_monitors
```

Two of the names begin with `create_`, nine begin with `get_` and two begin with `search_`. The remaining three are `run_saved_search`, `timeseries` and `validate_monitors`. You describe what you want in plain language, and Claude carries out the work of finding datasets, searching or aggregating events, and creating monitors or saved searches.